Anthropic's spending advice for fallback credit, the Claude Platform beta that discounts cached tokens when a refused request is retried on another model, has four parts:

1. Include the beta (`fallback-credit-2026-07-01`) on every request that might be refused.
2. Send the retry within 5 minutes, before the credit token expires.
3. Continue from the refused request's partial response whenever that is possible.
4. Monitor best-effort retries, because they succeed at the normal price when the token fails.